"Document in your MCP repo" is the second step in the distribution approach recommended by Anthropic's "The Complete Guide to Building Skills for Claude." It follows hosting the skill on GitHub. The author adds a section to the MCP documentation that does three things: it links to the skill, explains why using the MCP server and the skill together is valuable, and provides a quick-start guide.